**After I removed the beta header from our Claude Plugins API calls, my check for `credential-exposure` quit matching. Did the scanner stop flagging it?**

The spelling changed, and your comparison is missing it. The Plugins API for Claude Enterprise left beta on December 14, 2026. For a request without the `ce-plugins-2026-09-01` beta header, the response's `content_scan.reason` values use underscores in place of hyphens, so you now get `credential_exposure`. SDK and `ant` CLI releases that send the beta header get the hyphenated form, `credential-exposure`. Since the format depends on whether the header is sent, go through any code that compares these values before you upgrade an SDK or the CLI.